Callum oversees a farm-equipment dealer's support bot. He wants a weekly chart of why Claude's replies ended, and he needs every possible category so that the chart has no unlabeled column.

The Claude Messages API enumerates them in the `StopReason` type, which has eight values:

1. `"end_turn"`
2. `"max_tokens"`
3. `"stop_sequence"`
4. `"tool_use"`
5. `"pause_turn"`
6. `"refusal"`
7. `"model_context_window_exceeded"`
8. `"schema_enforcement_failed"`

His first draft counted only `"end_turn"`, `"max_tokens"` and `"stop_sequence"`, which would have left five values without a label. Callum adds columns for `"tool_use"`, `"pause_turn"`, `"refusal"`, `"model_context_window_exceeded"` and `"schema_enforcement_failed"`, and he matches on the exact strings, since `StopReason` is defined as these eight string values.